Scheduled tasks in Claude Desktop on 3P follow a file approval rule from version 19.56994.0. A scheduled task that runs on its own exchanges no files with a managed MCP server (a connector that the organization deploys to users' devices) until the task's user approves. Files that a tool returns inside its result are the exception. Sending a file and saving a file each need their own approval. Existing tasks fall under the rule as well, so administrators should tell the users of those tasks before the update.